**Running a Claude Enterprise MCP tunnel with or without Kubernetes**

Kubernetes is not required for an MCP tunnel in Claude Enterprise. A team that has a Linux host and no cluster can deploy the tunnel stack there with Docker Compose, and later find its release from the image digests in the deployment directory's `.env` file. A team that does run Kubernetes deploys the stack with Helm, and `helm list -n mcp-tunnel` shows the chart version of an install made with `helm`.